**Q: I ran `go get github.com/anthropics/anthropic-sdk-go` from memory. Is that the right module path for the Anthropic Go SDK? And why can't I find `WithAPIKey` on the `anthropic` package?**

The path you want ends in `/v2`. Install the Anthropic Go SDK for the Claude API like this:

```bash
go get github.com/anthropics/anthropic-sdk-go/v2
```

Your imports carry the same suffix. The main package is imported under the name `anthropic`, even though the path ends differently. Client options such as `WithAPIKey` live in a separate `option` package, which explains why you couldn't find it:

```go
import (
	"github.com/anthropics/anthropic-sdk-go/v2" // imported as anthropic
	"github.com/anthropics/anthropic-sdk-go/v2/option"
)
```

You then write `anthropic.NewClient(...)` and `option.WithAPIKey(...)`. The library needs Go 1.25+.